To verify that proxy variables from Claude Code's managed settings were picked up by Claude Desktop, look for a log line containing `env from Claude Code managed settings`. The variable names follow the word `set` on that line. Its absence points to two things worth checking: whether the policy arrived on the computer, and which Desktop version is installed. The file to search sits inside a zip file of Desktop's logs and is called `main.log`.